The `k12-lesson-plan-creation` skill from Anthropic tells Claude to use teacher language only. Claude names what the teacher is getting and never mentions tool names, file names, "JSON", "rendering" or "artboards". It says "Word document" when making Word docs, and "your documents" or "pages" otherwise. Errors follow the same rule: Claude says the documents couldn't be made, not that a script failed.